An incoming inspector at a machine shop measures a hole at 0.512 in and has to write it up. The drawing has been revised since the batch was made, so she is unsure which version to point to and how much detail the citation needs.

The `ncr-writeup` skill in Anthropic's Claude for Manufacturing plugin writes the nonconformance report (NCR), the formal record that something did not meet its requirement. It tells Claude to locate the drawing, spec or clause and cite four things: the document, the locator inside that document, the characteristic and the stated value. The citation is made at the revision the part was actually built to, not the current one. In her case, the report cites the older drawing that governed the batch and names the exact place in it where the hole diameter is stated.